To get one spec with a fixed structure, quoted evidence for decisions and flagged conflicts out of a folder of design threads, notes and screenshots, point Claude Cowork at that folder and paste in this example prompt: "Assemble everything in this folder into a single design spec. Structure it as problem, goals, constraints, proposed solution, open questions, and out of scope. Quote the source for any decision already made and flag anything contradictory." The prompt runs with or without the Design plugin.